The cloud team told Tomás, a help-desk lead, to "use the AWS profile option" when connecting Claude Desktop on 3P (the third-party inference deployment) to Amazon Bedrock. In the **Bedrock credentials** card of the in-app configuration window, he finds a **Credential kind** field whose labels don't match the team's words.

Each authentication approach has its own label:

| Authentication approach | **Credential kind** |
| - | - |
| Bearer token | **Static API key** |
| In-app AWS sign-in | **Interactive sign-in** |
| Named profile | **Cloud vendor profile** |
| Identity provider sign-in | **Identity provider sign-in (OIDC)** |
| Credential helper | **Helper script** |

The team meant a named profile, one defined in the AWS config file on each device, so Tomás selects **Cloud vendor profile**. The selection decides which fields appear: the **AWS profile name** field is shown, while the bearer token and SSO fields are hidden.